Version 2.63.0 of the Java SDK (`com.anthropic:anthropic-java`) is the minimum for one Claude Managed Agents (beta) setting: the permission policy that lets a tool call pause until the application approves or denies it. That policy is named `auto`. It is applied in the default configuration of the agent toolset, and the class that expresses it is `BetaManagedAgentsAutoPolicy`. Check the dependency version in an older project before adding these lines.

```java
BetaManagedAgentsAgentToolset20260401Params.builder()
    .defaultConfig(BetaManagedAgentsAgentToolsetDefaultConfigParams.builder()
        .permissionPolicy(BetaManagedAgentsAutoPolicy.builder().build())
        .build())
    .addConfig(BetaManagedAgentsWebSearchToolConfigParams.builder().enabled(false).build())
    .addConfig(BetaManagedAgentsWebFetchToolConfigParams.builder().enabled(false).build())
    .build();
```